Aiko, who buys social ads for a skincare label, watches a finished clip and finds all twelve seconds too smooth, more like a render than a creator filming herself. She wants to know where the gloss came from.

The QuickDesign skill's workflow for UGC video, meaning ads that look like real creator posts, points to the still image made earlier. The edit that `nano-banana-2` makes of the creator's photo becomes Segment 1's `@Image1` for Seedance R2V, the reference-to-video model, and Seedance derives its first frame from it. The skill says that if this edit looks "AI-rendered polished" rather than like a "real creator selfie", the entire 12-second video inherits the polish and the authenticity is lost.

For Aiko, the place to look is the image prompt. The skill has Claude begin it with `Edit @Image1: ...` so that the selfie's lighting and grain carry into the video.